`web_search` searches the web for information, so in Claude Managed Agents it is the tool to enable when a job must find pages. Its sibling in `agent_toolset_20260401`, `web_fetch`, is enabled when a job must read a URL's content. Each has its own entry in `configs`, which allows search without fetch:

```json
"configs": [
  { "name": "web_fetch", "enabled": false },
  { "name": "web_search", "enabled": true }
]
```